A workout-planning app picks an animation by scanning Claude's status text for keywords: a dumbbell when the line contains "strength," a running shoe when it contains "cardio." The matching worked in the developer's tests, and he is about to add more patterns to the list.

The text being scanned is a thinking title, a short line that says what Claude is working on while it thinks. Titles are a beta Messages API feature, obtained by streaming, setting `thinking.display` to `"titles"`, and sending the `thinking-display-titles-2026-12-01` beta.

Titles should not be parsed. Their wording, number, and language can all change, so a keyword rule may stop matching, and logic that expects a certain count of titles may break. The app should print the latest title as plain display text and use one neutral animation that doesn't depend on the words.